# Design Note: Pipelines Behind a Claude Router

**Context.** Our video script generator uses a routing workflow. A router classifies each topic that a user submits and forwards it to a single specialized pipeline. Claude acts as the router, which is the usual arrangement for this pattern.

**Categories.** Design started with defining the types of content that the product might need to handle. We settled on six: Entertainment, Educational, Comedy, Personal vlog, Reviews and Storytelling. Each one has a pipeline.

**What a pipeline may contain.** A pipeline owns its workflow, prompts or tools, which gives the design two advantages:

- *Prompts fitted to the job.* A category's prompt is written for that use case alone, and this raises output quality.
- *Tools fitted to the job.* Categories are free to use different APIs, databases or processing steps. The Reviews pipeline could query a database that the Comedy pipeline never touches.

**Growth.** Adding a seventh category is easy under this design. We would add its label to the router's options and build its pipeline, and the six existing categories would be unaffected.

**Cost.** Since a request reaches exactly one pipeline, the system runs only the processing that the request needs. A topic classified as Storytelling never triggers the steps that belong to Reviews or Personal vlog, so extra machinery in one pipeline adds nothing to requests that are routed elsewhere.